An analyst at a shipping broker notices that a Claude Tag rule catches some requests to a host and misses others to that same host. She asks how a rule decides which requests fall under it. In the Claude API's beta types, `BetaClaudeTagBundleDomainMatch` describes the requests that a Bundle Domain covers, where a Bundle Domain is a rule in a Bundle that allows or blocks requests. The covered requests are those that fit every field. A request that fits some fields but misses one is outside the rule, which can explain what she sees.

Two related objects specify the requests to cover: `BetaClaudeTagBundleDomainMatchParam` and `BetaClaudeTagBundleDomainMatchUpdate`. In the update object, a field left out is unchanged, so the fields she omits while adjusting the rule keep their current values.